**Q: Our customers design their own forms in a builder, so the fields aren't known until the request runs. There is no class I could define ahead of time. Can Claude still fill in those forms as JSON?**

Yes. Structured outputs, the Claude Platform feature that makes Claude's response follow a JSON schema, accept the schema as plain (raw) JSON. Code that assembles a schema at runtime is one of the three cases where raw JSON is the right choice. The other two are a schema loaded from a file and one taken from an OpenAPI spec. In all three, the schema doesn't come from a type in your programming language.

Build the schema from each form definition, set `additionalProperties` to `false` on every object, remove unsupported features (they return a 400 error), and pass it in `output_config.format`.